Ctrl+C in the terminal view of `ant beta:sessions connect`, the `ant` CLI command that attaches a terminal to a Claude Managed Agents session, detaches the terminal. Ctrl+D does the same when the input line is empty. Neither key stops the session, which keeps running. Running `ant beta:sessions connect <session-id>` again reattaches and reloads the full history.